`/threads/{tid}/events/stream` looks like a valid Claude Managed Agents (beta) path, but it does not exist. The `/events/stream` suffix belongs to the session level only, as in `GET /v1/sessions/{id}/events/stream`. A thread's stream has no `events` segment, and its full path is `GET /v1/sessions/{sid}/threads/{tid}/stream`, where `{sid}` is the session ID and `{tid}` is the thread ID. A wrong path produces a 404 on the stream URL.